An `input_json` event in the Anthropic Python SDK carries one fragment of a tool call's input in `event.partial_json`. Its companion, the `text` event, carries response text in `event.text`. Both come from iterating the stream that `client.messages.stream(...)` opens, and printing them with `end="", flush=True` displays a tool-using turn as it unfolds. If the tool has `eager_input_streaming` set to `True`, the fragments arrive immediately.

```python
with client.messages.stream(
    model="claude-opus-5-6",
    max_tokens=64000,
    tools=tools,
    messages=messages,
) as stream:
    for event in stream:
        if event.type == "text":
            print(event.text, end="", flush=True)
        elif event.type == "input_json":
            print(event.partial_json, end="", flush=True)
```